Victor's cron job asks Claude Code to fix a failing script. The log shows that Claude's attempt to change a file was denied. He passed no permission options at all.

With Claude Code v2.1.302 or later, non-interactive `claude -p` runs start in the Manual permission mode when nothing sets a permission mode. In a Manual mode `claude -p` run, a tool call that needs approval is denied unless something approves it, such as a `PermissionRequest` hook or an MCP tool passed with `--permission-prompt-tool`.

Victor can supply one of those approvers. He can also list the tools with `--allowedTools`, so that Claude uses them without a permission prompt:

```bash
claude -p "Find and fix the bug in auth.py" --allowedTools "Read,Edit,Bash"
```

Another option is a session-wide baseline set with `--permission-mode`, such as `acceptEdits`.